The deletion blind spot of eval transcripts matters whenever a hill-climbing round proposes cutting a block from a Claude-powered app's prompt. A transcript displays the actions that the block causes. It does not display what the block prevents, or what it enables without any visible action. To compensate, a proposal to remove something names the cases expected to regress as well as the cases expected to recover.